A merchant who types "That works — approve it." into the portal chat of ACME Travel, the travel demo in Anthropic's anthropics/commerce-agents repository, will see nothing applied under the default behavior. The staged change waits for approval on its preview card, whose button does the applying. To have a chat approval be enough, set `MERCHANT_REQUIRE_HOST_APPROVAL=0`.